# Troubleshooting Claude Cowork on Web and Mobile

**The mobile message box shows no "Cowork" option.** The option normally sits in the bottom left corner of the message box. Update Claude for iOS or Claude for Android to the latest version, and apply the same fix in the Claude Desktop app. An account with the new Claude experience, which combines chat and Cowork, has no such option at all, so just describe the task.

**A session is running but can't open files on my computer.** Check whether the Claude Desktop app is open on that computer. A cloud session keeps going when the app is closed but loses its path to local files. Confirm also that the folder is one you connected, because Claude reaches no others and works within the permissions you set.

**A local connector or plugin does nothing from my phone.** Local connectors, including plugins with local MCP servers, work only through the desktop app. Browser use and computer use from web and mobile have the same dependency, even for a session that runs in the cloud.

**My project won't start a Cowork session on the web.** Projects exist on every surface, but one tied to a local folder supports Cowork sessions on desktop only.

**Cowork's output never showed up in the project.** Cowork uses a project's knowledge as context and leaves the project's contents unchanged. Add what you want to keep yourself.

**An artifact is missing.** Look at its creation date. Live artifacts made before August 19, 2026 are available only in the desktop app, and artifacts made on or after that date are available in the desktop app and on the web.